**SEP-1303 and backwards compatibility**

SEP-1303, a Model Context Protocol (MCP) proposal created 2025-08-05 with status Final, treats input validation errors as Tool Execution Errors (tool results with `isError: true`) rather than Protocol Errors (standard JSON-RPC errors). It describes this change as backwards compatible. Two of its reasons are that the change does not alter the protocol structure and that it only clarifies existing ambiguous behavior. The ambiguity was that "invalid arguments" were listed as Protocol Errors while "invalid input data" was listed as a Tool Execution Error. As a finalized record, the SEP does not reflect later protocol changes.